A subtitle-translation service has Prometheus watching all of its backend programs except the agent server, which the developer checks by squinting at log timestamps. She wants proper numbers and request traces.

Self-hosted Claude Managed Agents supports both, but the server records no traces or metrics until you turn them on with the standard OpenTelemetry environment variables. Once enabled, they are sent only where those variables point. Metrics have a second route that suits her existing setup: a Prometheus metrics endpoint, which is off by default and has the default address `localhost:9464`.

Data from the weeks before she enables them doesn't exist, since nothing was recorded. The server also stores no traces or metrics afterward. How far back she can look depends on the retention of her collector and her tracing backend.